**`analytics.skills.list` and `analytics.artifacts.list` (Anthropic TypeScript SDK, beta)**

`client.beta.organization.analytics.skills.list({ ...params })` is a beta method of the Anthropic TypeScript SDK that calls GET /v1/organizations/analytics/skills; what it returns is `BetaAnalyticsSkillActivitiesPageCursor`. Next to it, `client.beta.organization.analytics.artifacts.list({ ...params })` calls GET /v1/organizations/analytics/artifacts and produces `BetaAnalyticsArtifactActivitiesPageCursor`. Neither sub-resource has any method besides `list`, which takes one object of request parameters.

```ts
client.beta.organization.analytics.skills.list({ ...params })
// -> BetaAnalyticsSkillActivitiesPageCursor
client.beta.organization.analytics.artifacts.list({ ...params })
// -> BetaAnalyticsArtifactActivitiesPageCursor
```